**Decision guide: controls for a workspace on the Anthropic managed card**

The **Anthropic managed** card in the Claude Console holds workspaces that use storage run by Anthropic, and it is the default for the Claude models that require 30-day data retention. If the workspace is eligible for Enterprise Frontier Safeguards (EFS, in beta) but stays on this card, Enterprise Data Controls gives it two decisions.

**Whose key encrypts the data?**

| Choice | Result |
| --- | --- |
| Attach nothing | Anthropic encrypts with an Anthropic-managed key. |
| Attach a customer-managed key (CMEK) | A key in your own key management service encrypts the data. Allow up to a day on a workspace already serving traffic. Attaching is permanent and turns off some features. |

**Who reviews findings?** Anthropic Human Review lets a small, specialized team at Anthropic review what automated safety monitoring finds. On Claude Platform with Anthropic-managed storage, look for **Who reviews flagged cases?** in the Claude Console. If it is shown, you have two options:

| Choice | Result |
| --- | --- |
| **Anthropic** | Human Review is on. |
| **My organization** | Human Review is off. |

Either change takes up to 2 hours to apply.

**What neither decision changes.** Anthropic still stores the workspace's Sealed Safety Data, the encrypted prompts, responses and model reasoning. Enterprise Data Controls therefore isn't EFS and isn't Zero Data Retention (ZDR), whichever options you pick. If you want that data written to storage you own, choose EFS, where the reviewer question disappears because Human Review is always off.